**Q: Claude's RT plugin: which tools find and read tickets?**

The RT (Request Tracker) plugin in the Claude marketplace is an MCP (Model Context Protocol) server, and its tools for searching and reading tickets include these five:

- `search_tickets`
- `get_ticket`
- `get_ticket_history`
- `get_transaction`
- `get_ticketsql_grammar`

They line up with two capabilities in the plugin's listing: searching tickets with TicketSQL, and reading ticket details and history. TicketSQL is the query language used for the ticket searches, and it appears in the name of the last tool, `get_ticketsql_grammar`. The tickets come from a live RT (Request Tracker) instance, which the server reaches via the REST2 API.